Henrik, a retired surveyor who writes mapping scripts as a hobby, has just linked his phone to his bot. He would like it to stop answering unknown people who happen to message it.

The default access policy of the Telegram plugin for Claude Code is `pairing`. That policy is meant for capturing IDs: the bot answers a direct message with a pairing code, which is how Henrik got in. Under it, strangers can get pairing-code replies too. The plugin's README therefore recommends switching to the `allowlist` policy once the user is in, so that strangers don't get those replies.

Henrik can ask Claude to make the change, or run the command directly in his Claude Code session:

```
/telegram:access policy allowlist
```